**Fifteen minutes of silence, or unlimited: extending a Java stream's patience**

Five minutes without data is enough to fail a Claude API stream that has started, under the defaults of the Anthropic Java SDK. An application that expects longer gaps can triple the allowance or switch it off:

```java
// 15 minutes with no data allowed
Timeout.builder().read(Duration.ofMinutes(15)).build()

// No limit
Timeout.builder().read(Duration.ZERO).build()
```

Whichever object is chosen goes in as the streaming request's `timeout`. The setting that does the work is `read` on `Timeout.builder()`, which takes a `java.time.Duration`.